Before spending an afternoon on a draft AI policy, a privacy counsel wants to know whether its citations came from a live search and how many decisions await him. The policy-starter skill, in the ai-governance-legal plugin of Anthropic's claude-for-legal repository, puts a reviewer note above the draft's header, per the `## Outputs` section of the team's practice profile. It has five lines:

> **⚠️ Reviewer note**
> - **Sources:** web search ✓ / not connected — cites from training knowledge
> - **Read:** practice profile · [N] published model policies
> - **Flagged for your judgment:** [N] `[review]` items inline · [N] open questions per section
> - **Currency:** searched for developments since [date]
> - **Before relying:** this is a DRAFT — bring to [approver from practice profile], don't distribute until adopted

The Sources line answers his first question, and the third line answers his second.